**`ProxyCommand` hosts and host key checks in Claude Desktop's built-in client**

A `ProxyCommand` in a host's `~/.ssh/config` entry doesn't exempt that host from verification. Claude Desktop's built-in SSH client gives it the same host key check as a host reached directly, which means that its key normally has to be a plain entry in `~/.ssh/known_hosts`. The version matters: before Claude Desktop 2.9939.0, the built-in client skipped host key verification for hosts reached through a `ProxyCommand`.